The `tools` array of a Claude Managed Agents (beta) agent can hold an `agent_toolset_20260401` entry and an `mcp_toolset` entry side by side. Each entry may carry its own `default_config.permission_policy`, which controls when that toolset's calls can run. In this Python example, the server decides on agent toolset calls, and MCP calls wait for your approval:

```python
tools=[
    {"type": "agent_toolset_20260401", "default_config": {"permission_policy": {"type": "auto"}}},
    {"type": "mcp_toolset", "mcp_server_name": "github", "default_config": {"permission_policy": {"type": "always_ask"}}},
]
```

The agent's `mcp_servers` array must include a server whose `name` is `github`.